A developer building a tasting-notes writer for wineries knows that each winery's Claude access token expires, but has not yet found where to send the renewal or which HTTP library to add to the project.

With Linked billing (Claude Platform OAuth, in beta), each linked customer has an access token that bills only that customer, and new tokens come from `https://auth.claude.com/v1/oauth/token`. Anthropic's Python refresh sample posts a JSON body there with `httpx2`. That package comes with the Anthropic SDK, so a project that already has the SDK needs no extra dependency for it.

```python
import httpx2  # comes with the Anthropic SDK

TOKEN_URL = "https://auth.claude.com/v1/oauth/token"
REQUEST_TIMEOUT = httpx2.Timeout(10, connect=2)

response = httpx2.post(TOKEN_URL, json=request, timeout=REQUEST_TIMEOUT)
```

Here `request` is the dictionary with the grant type, the winery's refresh token, and the app's client credentials. Leave retry logic off this call, because a late retry ends the winery's link.